Listing a folder such as `src/` and reading a file such as `primes.py` call for the same command from Claude. The difference lies in the path, found in the `tool_use` content block of the API response. If the path names a file, the application reads it, and if it names a directory, the application lists what is inside. The command that covers both cases is `view`, part of the Claude API text editor tool. For a file:

```json
{
  "type": "tool_use",
  "id": "toolu_01A09q90qw90lq917835lq9",
  "name": "str_replace_based_edit_tool",
  "input": {
    "command": "view",
    "path": "primes.py"
  }
}
```